**`server_tool_use` or `mcp_tool_use` with no result block**

A `server_tool_use` or `mcp_tool_use` block that lacks a result block tells you that a Claude API server tool is still waiting to run. If the follow-up request keeps it from running, the error contains `was found without a corresponding ... block`, where `...` is varying text. The message wording and the previous `stop_reason` show why. Take the first case that matches, in this order: the request no longer defines the tool; the previous `stop_reason` was `tool_use`; the previous `stop_reason` was `pause_turn`.